**Steering older Claude Code versions off Sonnet 4.5**

A configuration that never mentions Sonnet 4.5 can still reach that retired model on Microsoft Foundry or Google Cloud's Agent Platform if Claude Code is older than v2.1.332. There `sonnet` points to it, as does Foundry's default model. Redirecting the alias takes `ANTHROPIC_DEFAULT_SONNET_MODEL`, given a newer model like `claude-sonnet-5` or, on Foundry, the deployment name of the newer model. On Agent Platform your chosen Sonnet can then turn into the default model, which you prevent by also setting `ANTHROPIC_DEFAULT_OPUS_MODEL`.

```bash
# Agent Platform
export ANTHROPIC_DEFAULT_OPUS_MODEL='claude-opus-4-8'
export ANTHROPIC_DEFAULT_SONNET_MODEL='claude-sonnet-5'
```